An in-house lawyer at a coffee roaster finds a rival selling bags under a nearly identical name and logo, and wants to know what the company would have to prove. The element templates file of the claim-chart skill, in the litigation-legal plugin of Anthropic's claude-for-legal GitHub repository, covers trademark infringement under Lanham Act § 32 / § 43(a) (15 U.S.C. §§ 1114, 1125(a)). Its three baseline elements are that the plaintiff owns a valid, protectable mark, that the defendant used a similar mark in commerce, and that confusion among relevant consumers is likely. Registration aids the first element but is not required for § 43(a). The file warns that the multi-factor likelihood-of-confusion test varies by circuit (Sleekcraft, Polaroid, du Pont, etc.), so she confirms her circuit's version. A patent infringement claim goes to the skill's patent mode instead.